Which prompt should a half-finished chat get? A ski-rental shop's assistant has shipped three system prompts this season. One customer's conversation began under the first and last succeeded under the second. The developer's instinct is to restore the first.

On a Claude model with preserved thinking, such as Claude Opus 5.5, the answer is the second. The conversation's newest thinking was produced after that version, so returning to an older one would invalidate it, and the Claude API request could fail the prefix check with a 400 error. Record the `system` and `tools` of each conversation's last successful request and keep sending them.

Pinning doesn't exempt a chat from safety changes. Append a `tool_removal` block in a system message (with the applicable beta header) or a plain instruction after the newest user message:

```json
{ "role": "system", "content": "Do not suggest binding release settings." }
```